The Productive connector for Claude is set up per person. Each user connects individually with their own Productive login, and the resulting connection authorizes access only to that account. Scope is also limited by organization: one connection covers one Productive organization at a time. These terms appear under "Access and security" in the connector's Claude marketplace listing.